The base64 image source, which embeds an encoded image in the request body, is the only way to send Claude an image on Amazon Bedrock, on Amazon Bedrock (bedrock-runtime), and on Claude Models on Google Cloud (Google managed). The Claude API offers two further source types, a URL to an image hosted online and a `file_id` returned by the Files API, but neither can be used on these three platforms.